**What does `server.extensionFiles.secretName` do in the Managed Agents Helm chart?**

*I spotted it while wiring up Vault and wondered if it's how files reach the server.*

It is. For self-hosted Claude Managed Agents, the server Helm chart takes the Kubernetes Secret named in `server.extensionFiles.secretName` and mounts each of its keys as a file under `/run/cma-server/extension-files/`. This is how a chart install receives a HashiCorp Vault AppRole secret ID. Put the secret ID in a Secret in the server's namespace, under a key such as `secret-id`, and name that Secret in the chart setting. Then point `approle.secret_id_file` at the mounted file:

```yaml
secret_store:
  type: hashicorp_vault
  address: https://vault.internal:8200
  prefix: cma-server/prod/
  approle:
    role_id: <role-id>
    secret_id_file: /run/cma-server/extension-files/secret-id
```

The file's name matches the key's name.